D&B Digital Audiences, a plugin in the Claude marketplace, is operated through natural language. Its listing names three things that users can do with it in Claude: discover relevant business and consumer audiences, explore targeting opportunities, and accelerate campaign planning. The audience intelligence behind these tasks comes from Dun & Bradstreet and from Eyeota, which is a Dun & Bradstreet Company.